# Choosing among EFS, Anthropic managed and Legacy ZDR

Three data-handling arrangements for Claude are worth comparing: Enterprise Frontier Safeguards (EFS, in beta, for eligible organizations), Anthropic managed (the default) and Legacy Zero Data Retention (Legacy ZDR). Two terms matter. Sealed Safety Data is prompts, responses and model reasoning encrypted in Anthropic's format. Safety Cases are the cases that automated safety monitoring flags.

**Which models do you need?** EFS and Anthropic managed both offer Claude's most capable models. Legacy ZDR has limited model and capability access.

**Is traffic monitored?** Anthropic runs automated safety monitoring on EFS and on Anthropic managed. Legacy ZDR has none.

**Where does Sealed Safety Data live?** EFS puts it in your bucket, in your cloud account. Anthropic managed puts it in Anthropic-managed storage. Legacy ZDR doesn't retain it.

**Who reviews Safety Cases?** On EFS, your team does. On Anthropic managed, the reviewer is either a small, specialized team at Anthropic or your team.

**Whose key encrypts the data?** EFS accepts your key, which is recommended, or an Anthropic-managed key. Anthropic managed accepts either kind too. On Anthropic managed, Enterprise Data Controls covers both review and the key.

Pick EFS when two things hold at once: you want the most capable models, and Sealed Safety Data has to stay in your own cloud account. You take on both of its parts, the customer-owned storage and the review of Safety Cases.

One model needs a specific check. Claude Opus 5.6 requires 30-day data retention unless your organization qualifies to use it with ZDR. An EFS-eligible organization can use EFS for it. An organization with Legacy ZDR might not need EFS for this model, and should check whether it can use Claude Opus 5.6 under its existing arrangement.